A protein chemist asked Claude to map hemoglobin beta chain variants onto a 3D structure, and the clickable result looks polished. She is tempted to accept it as is.

AI Fluency for Scientists, a Claude Academy course in beta, builds a spot check into this exercise, because separate datasets can number positions differently. After exploring what Claude made, she finds the sickle cell variant and clicks it. In the UniProt notes it sits at position 7, while in the Protein Data Bank structure it is position 6. The test is whether Claude noticed that offset. One variant whose correct placement she already knows gives her a direct way to check how the two files were joined.